`/mnt/session/uploads/` is the uploads directory of a Claude Managed Agents (beta) session, and it acts as the root for every `mount_path`, the field that sets where a mounted file lands. A value of `/data.csv` therefore does not put the file at the top of the sandbox's filesystem; it yields `/mnt/session/uploads/data.csv`. In this Python SDK example, `agent`, `environment` and `file` already exist:

```python
session = client.beta.sessions.create(
    agent=agent.id,
    environment_id=environment.id,
    resources=[
        {
            "type": "file",
            "file_id": file.id,
            "mount_path": "/data.csv",
        },
    ],
)
```